**Deciding whether custom tool output supplies fetchable URLs**

URLs returned by any custom tool are fetchable by a Managed Agents agent's `web_fetch` tool by default. To admit none of them, or to filter with an `only` or `except` list, use `client_tool_results` under `url_sources` in the `web_fetch` override. Listed names must belong to custom tools in that same `tools` array. Writing "none" equals `{"type": "none"}`, and "all" equals `{"type": "all"}`. The Claude API endpoint is `POST /v1/agents`, in beta with `anthropic-beta: managed-agents-2026-04-01`. Here `read_inbox` is an example custom tool:

```json
{"client_tool_results": {"type": "except", "tools": [{"type": "tool_reference", "name": "read_inbox"}]}}
```